`--init` and `--maintenance` are two Claude Code CLI flags that run Setup hooks before the session begins. They differ in the matcher, the value that selects which Setup hooks run: `--init` uses the `init` matcher, and `--maintenance` uses the `maintenance` matcher. Both flags work in print mode only, so each is combined with `-p`:

```bash
claude -p --init "query"
claude -p --maintenance "query"
```